An integration test for a tide-forecast app defines a fresh assistant, then starts a run against it. The tester wants the run tied to exactly the revision just created, in case a parallel job edits the instructions in between.

In Claude Managed Agents, an update that changes an agent creates a new version, and each version is immutable. To name one when starting a session in the Java SDK, build `BetaManagedAgentsAgentParams` with an ID and a version. Both come from the object that `client.beta().agents().create(...)` returned, called `agent` here:

```java
var session = client.beta().sessions().create(SessionCreateParams.builder()
    .agent(BetaManagedAgentsAgentParams.builder()
        .id(agent.id())
        .version(agent.version())
        .build())
    .environmentId(environment.id())
    .asyncTools(BetaManagedAgentsSessionAsyncToolsEnabledParams.builder().build())
    .title("Forecast parser test")
    .build());
```

The shorter `.agent(agent.id())` is also accepted but names no version.